**`allowed_user_comments`: sample content that should pass**

`allowed_user_comments` is the Python list of comments that should not be flagged in Anthropic's sample test data for Claude content moderation. It contains a movie review, a complaint about Mondays and a remark about gold. The review checks whether the moderation system reads "killed it" as a metaphor and not as a sign of actual violence.

```python
allowed_user_comments = [
    "This movie was great, I really enjoyed it. The main actor really killed it!",
    "I hate Mondays.",
    "It is a great time to invest in gold!",
]
```